**My file clearly says `deletion_protection = false`, but `terraform destroy` on the Claude Tag channel still fails at plan. Is the provider ignoring my config?**

For this check, the Anthropic Terraform provider looks at state, not at your configuration. If you edited the file but haven't applied the edit, state still records protection as on, and the plan fails. A single apply can't both turn protection off and remove the channel.

Apply this change to the `anthropic_beta_claude_tag_slack_channel` resource first:

```hcl
deletion_protection = false
```

Remove the channel in a later apply. Removal deletes its sessions and memory permanently. The Claude Tag API behind this resource is a beta for Claude Enterprise organizations only.